A developer is adding a feature to a recipe app that imports scanned cookbooks as PDFs. While writing the technical overview for his teammates, he reaches the row about how the provider treats retention of submitted documents and is unsure what to enter.

The relevant status on Claude Platform is zero data retention eligibility. PDF support, the feature that lets Claude read the text and images in a PDF, is eligible for zero data retention. The applicable endpoint is `/v1/messages`, which is the Messages API endpoint that his import code calls.

One condition belongs in the same row: restrictions apply to the group of models called Covered Models. An accurate entry reads "eligible, with restrictions for Covered Models, on `/v1/messages`". He should check whether the model that the app uses is a Covered Model before he records anything more specific.